**No memory stores or work listing for some AWS sessions**

On Claude Platform on AWS, a session running in a self-hosted environment cannot attach a memory store, and listing work with `GET /v1/environments/{id}/work` is not supported, while the remaining work endpoints are. Workers there skip Console environment keys, which fail, and authenticate with IAM/SigV4 or an AWS-Console API key plus `AnthropicSelfHostedEnvironmentAccess`. These rules belong to self-hosted sandboxes, a beta that also runs on the Claude API and is absent from Amazon Bedrock, Vertex AI and Microsoft Foundry.